Mei configures Claude Desktop for a marketing agency, but a colleague in another office holds the Microsoft Entra administrator role. Each time she changes the permissions of the local Microsoft 365 connector, she types out the scope names in an email and asks him to approve them one by one.

The configuration form offers a shorter route. As soon as the **Access** field (the connector's `scope` list) differs from the default scopes, the form shows an **Approve in Microsoft Entra** link. With it, a Microsoft Entra administrator can consent to everything under **Access** at once. Mei clicks **Copy link** and sends the result to her colleague. The link appears in the admin console, and the in-app configuration window shows it as well in Claude Desktop 20.10192.0 or later.